Kubernetes-mounted config on Claude Code's self-hosted runner is read differently from version 2.1.339. The change is breaking and applies to config mounted read-only from a ConfigMap or Secret, so review its settings, rules, hooks and `env` before you update. A step that links or copies the config into sessions should add only the files that are absent. Hook scripts in such config need this mode:

```
defaultMode: 0755
```